Helen administers laptops for a small studio, and a colleague asks why the strip at the top of a popped-out Claude Desktop session stays gray although their mod recolors the Code tab.

A Claude Code colors mod can tint the title bar of a session that is open in its own window. It does so by adding a six-digit hex color named `bg-title-bar` to both the light and the dark colors that `makeColors`, the theme-building function, returns.

The app version matters, so Helen checks it. The title bar color requires Claude Desktop v19.28495.1 or later. Anyone who uses a third-party provider instead of a Claude account needs v19.56994.1 or later. The colors mod itself needs Claude Code v2.1.324 or later in the Code tab. With `bg-title-bar` added, the colleague starts a new local session and opens it in its own window.